**Reading a Managed Agents session with AWS credentials**

A team holding an AWS access key ID, secret access key, session token, region and workspace ID can retrieve a Managed Agents session by signing the request with AWS SigV4, using the signing string `aws:amz:$AWS_REGION:aws-external-anthropic`:

```bash
curl https://aws-external-anthropic.$AWS_REGION.api.aws/v1/sessions/$SESSION_ID \
    -H 'anthropic-version: 2026-10-21' \
    -H 'anthropic-beta: managed-agents-2026-04-01' \
    --aws-sigv4 "aws:amz:$AWS_REGION:aws-external-anthropic" \
    --user "$AWS_ACCESS_KEY_ID:$AWS_SECRET_ACCESS_KEY" \
    -H "x-amz-security-token: $AWS_SESSION_TOKEN" \
    -H "anthropic-workspace-id: $ANTHROPIC_AWS_WORKSPACE_ID"
```

This is the form that the beta Get Session endpoint takes on Claude Platform on AWS, where the workspace ID is supplied as a header.